A paraplanner assembling a household's holdings notices three oddities: one stock has no cost basis, a private holding was last priced long before everything else, and a spouse's outside account looks familiar.

The data-sanity gate in the portfolio-rebalance-review skill of Anthropic's Claude for Financial Advisors plugin has a check for each. Completeness flags a position missing cost basis, quantity or an asset-class/sleeve tag, rather than silently excluding it from drift or tax calculations. Staleness flags a mark, or valuation, whose as-of date is materially older than the rest of the portfolio, which is common for private or illiquid holdings priced less often than public ones. Duplication flags exposure that may be represented more than once: a held-away account already visible through the primary connector, or a fund-level position pulled into the same table as its lookthrough decomposition into underlying constituents.